The monthly Claude API credit pool on a Claude Team plan follows the plan's seat count. Each time credits are deposited, the amount is calculated from the seats on the plan at that time. A seat added after one deposit therefore shows up in the next cycle's credits, subject to the pool's $500 monthly cap.